A tutoring platform lets students work on a coding project with an agent, often pausing for dinner and returning hours later. The developer noticed that the sandbox shuts down during those pauses, so she began writing code to zip the project and restore it before every message.

With self-hosted Claude Managed Agents on Kubernetes or Docker Compose, an ordinary pause needs no such step. Each session has its own `/workspace` volume, the storage behind the agent's working directory. A sandbox stops when its session is idle, and the next sandbox finds the same files.

One student's session therefore has a separate volume from another's, and a returning student's project is still in `/workspace`. The volume doesn't last forever: Docker Compose removes it 7 days after the last turn if the session is idle with no tool call waiting, and Kubernetes keeps it until the session ends or passes an idle limit you set.